# Troubleshooting: a Claude Managed Agents session paused with `budget_reached`

**Symptom.** A multiagent session in Claude Managed Agents pauses and reports `budget_reached`.

**Cause.** The session has an enforced list-cost budget, and its spending has reached the cap. The Claude Cookbook recipe "Budgets: cap what a session can spend" (July 2026) covers this pause and shows spend accumulating through `session.usage` events.

**Find where the money went.** Three other July 2026 recipes help with the diagnosis.

1. Look at the threads. In the orchestrator pattern, a frontier model plans and synthesizes while cheap search workers do token-heavy web reading in parallel threads. That recipe attributes cost with each thread's `usage.list_cost`. It also uses the session budget as a guardrail on fan-out, so in this design the pause can be the guardrail doing its job.
2. Check the advisor. An advisor is a roster entry that lets a mid-tier working model consult a more capable model within a turn. Every consultation shows up on the event stream and can be priced from the advisor thread's usage. Code that reads consultations should also handle the redacted delivery arm.
3. Watch a run as it happens. "Multiagent: watch a curriculum team work in real time" streams the coordinator and its subagents live through per-thread event deltas.

**Fix.** The cap is changed with `sessions.update`, which can raise, lower or remove it. To adjust the team itself, the curriculum-team recipe shows how to set model effort for each agent and how to update agents without the version round trip. It also covers seeding a session with `initial_events`.